**Can I set `unattendedLimitMinutes` to 0 for no limit, or to 5 for a strict one?**

*Most tools I've used treat 0 as unlimited. Does the Claude Desktop SSH host setting work that way?*

It doesn't. `unattendedLimitMinutes`, in `/etc/claude-desktop-ssh/settings.json` on a Linux SSH host, sets how long Claude Desktop's remote server and Claude Code engines run with no connection (Claude Desktop 6.6395.0 or later on each device). The value must be a whole number of minutes with no quotes:

```json
{"unattendedLimitMinutes": 60}
```

`0`, a negative number, a fraction, and an empty file are errors, and remote servers then start no new engines until root fixes the file. A value of 5 is accepted, but 1 to 14 all count as 15. Anything above 43200, which is 30 days, counts as 43200.